An engineering lead at an insurance software firm has to estimate how long a first working version of a regulated benefits calculator might take, and what material an AI model would need. DXC Technology's experience, told in Anthropic's customer story, gives one data point. DXC executive Bill Pieroni recalled five inputs: "We fed Claude the regulations, the legislation, documented rules, our system algorithms, and our own DXC calculators." With those, he said, "We stood a working SmartApp up in eight hours." A Smart App, at DXC, is a purpose-built agent for a single job. This one handled pre-injury average weekly earnings in workers' compensation, the figure that determines what an injured worker receives while recovering, and a calculation on which projects tend to fall months behind.